**`input_json_delta` and its `partial_json` string**

An `input_json_delta` delivers part of a tool call's input while the Claude Messages API streams a `tool_use` block. The part is found in `partial_json`, and it is a string holding incomplete JSON rather than a finished object. A fragment can break off in the middle of a value, as this one does in the middle of a city name:

```json
{"type": "content_block_delta", "index": 1, "delta": {"type": "input_json_delta", "partial_json": "{\"location\": \"San Fra"}}
```